**Reading a field from a tool result inside Claude's script**

Before comparing an employee's travel total with the allowed amount, the script needed the `travel_budget` value out of each `get_custom_budget` result. In the November 24, 2025 Claude Cookbook example of Programmatic Tool Calling, where code written by Claude calls tools through the Claude API's code execution environment, `claude-sonnet-4-6` imported `json`, parsed the result first and indexed into it afterward:

```python
budget_info = json.loads(budget_results[i])
actual_budget = budget_info['travel_budget']
```

The parsing step applied to each result was Python's `json.loads`.